**Q: Why does every route in the road trip planner call `ownedSession()` before doing anything? The session ID is right there in the cookie.**

The cookie can't be trusted on its own. In the road trip planner quickstart in `anthropics/claude-quickstarts`, the session cookie is browser input, while the server's credentials can see every Managed Agent session in the workspace.

So every route that takes the session cookie runs `ownedSession()`, defined in `src/lib/client.ts`, before any other API call, and it refuses the request when that function returns null. The quickstart's CLAUDE.md treats this as an invariant and extends it to future code: any new route that touches a session must use `ownedSession()` as well.